**Small eval here. If I hold tasks back for the final confirmation run of my Claude API latency search, there's not much left to search with. What now?**

Setting tasks aside is conditional. In a measured latency search, the final re-run is the fresh pass that produces the numbers you report for the chosen results. You reserve separate tasks for it only when both sets, the one you search on and the one you hold back, still have enough tasks for the percentile you chose.

If splitting would leave either set too small for that percentile, don't split. Run the final re-run as a fresh pass over the same tasks, and state in the report that this is how it was done. Settle the choice along with your decision rules, before the first comparison.